**How to drive your Managed Agents from Claude Desktop, Claude Code or claude.ai**

The Managed Agents: MCP Server (TypeScript) quickstart in Anthropic's claude-quickstarts repository is an MCP (Model Context Protocol) server that exposes the Claude Managed Agents Sessions API as nine tools. With it, Claude Desktop, Claude Code or claude.ai can operate the agents that already exist in your workspace.

**Set it up.** Every quickstart ships its own README and setup instructions, so follow this project's README for specifics. The general steps across the repository are these:

1. Clone the claude-quickstarts repository.
2. Navigate to the directory of the quickstart you want.
3. Install the required dependencies.
4. Set your Claude API key as an environment variable.
5. Run the quickstart application.

**Pick a transport.** The server works over stdio or over Streamable HTTP.

**Use the tools.** A conversation with an agent follows four moves:

1. List the agents in the workspace.
2. Start a session.
3. Send a message.
4. Wait for the reply.

A Managed Agents session has an event stream. One of the nine tools, `wait_for_idle`, turns that stream into a single request/response call.

**Note the access limit.** The project includes an agent allowlist, which limits what the holder of a bearer token can reach.